One Slack-side action both silences Claude and removes a workspace's Claude Tag data from Anthropic's side, including sessions, transcripts, memory, and the installation credential, the token the app uses to read and post. Bundles and members' one-to-one direct message routines survive it. That action is a Slack admin's uninstall of the Claude app, which otherwise matches disconnecting the workspace. On Enterprise Grid, neither result is assured: where the Grid is connected to Claude and the workspace is also part of an org-wide installation, Claude goes on responding and the data may remain.